**When Claude's copy of a record doesn't match the original**

An outdated value, an omitted detail, or a figure with no stated origin are the three things to look for after Claude pulls an item from a tool connected to your channel. You spot them by opening the item where it lives and setting it beside Claude's version. Report any mismatch in the thread so that Claude can fix its answer. This comparison is the way to check a record fetched by Claude Tag.